**Using AWS credentials to archive a Managed Agents session**

A team that holds AWS credentials archives a Claude Managed Agents session (beta) by signing the request for the service name `aws-external-anthropic` in its region:

```bash
curl https://aws-external-anthropic.$AWS_REGION.api.aws/v1/sessions/$SESSION_ID/archive \
    -X POST \
    -H 'anthropic-version: 2026-10-21' \
    -H 'anthropic-beta: managed-agents-2026-04-01' \
    --aws-sigv4 "aws:amz:$AWS_REGION:aws-external-anthropic" \
    --user "$AWS_ACCESS_KEY_ID:$AWS_SECRET_ACCESS_KEY" \
    -H "x-amz-security-token: $AWS_SESSION_TOKEN" \
    -H "anthropic-workspace-id: $ANTHROPIC_AWS_WORKSPACE_ID"
```

`$AWS_REGION` appears in both the hostname and the signing string, while `$AWS_SESSION_TOKEN` and `$ANTHROPIC_AWS_WORKSPACE_ID` go into headers. This is the Archive Session call for Claude Platform on AWS.